Getting today's machine failure diagnosed and into tomorrow's production report takes a sequence of work that one skill in the Claude for Manufacturing plugin covers from start to finish. The sensor window, the maintenance history and its free-text close-out notes are among the things read during that sequence. The skill that runs it is called breakdown-to-next-report.